**Relocating a file or trimming reminders alters what Claude trusts**

A developer on Claude Haiku 5.5 decides to take an embedded file out of the top-level `system` prompt and to inject reminders on fewer turns, aiming to stop replayed `thinking` blocks from failing their match. The model now receives or trusts different content than before, so an eval has to confirm quality, unless the change is a safety fix, which ships without that wait. In a preserved-thinking migration, both edits belong to the category of fixes that change what Claude is told or trusts, which is not behavior-preserving.